**My agent jobs can run a long while. Should my backend hold the stream open the whole time just to catch the big moments?**

A webhook covers that case. A Claude Managed Agents session is a long-running interaction, and the platform gives you two ways to follow it. The SSE (server-sent events) event stream carries most real-time interaction with the session. Webhooks notify your endpoint when a major state change happens, with no polling, and they cover related resources such as vaults, agents, deployments and environments as well as sessions. Use the stream for live back-and-forth and webhooks for milestones. Managed Agents webhooks are a beta feature under the beta header `managed-agents-2026-04-01`, available on the Claude API and on Claude Platform on AWS.